A CNC machine shop's quoting software needs an agent to open CAD files with tools installed on the shop's own machines. The developer assumes this means running the entire agent stack locally and starts pricing a database server.

That is more than the need requires. Self-hosted Claude Managed Agents, where you host the service (API, agent loop, and storage) along with the sandboxes, is meant for two needs. Either you must store agents, sessions, and session history yourself, or model calls must go to an inference provider that you choose: Amazon Bedrock, Claude Models on Google Cloud (Google managed), Microsoft Foundry, or your own model gateway. One of the two is enough.

The shop has neither. It only wants tools to run on its infrastructure, so self-hosted sandboxes fit. The shop hosts the isolated workspaces where tools run commands and work on files, and Anthropic runs the service.